More than a day has passed since a developer on an invoice-extraction tool uploaded this answer to Anthropic's request to investigate some messages. No error arrived, and the request hasn't moved.

```json
{
  "schema_version": 1,
  "case_id": "rvc_01Hq3Zt8KpWv5NcR2yLbXs7D",
  "submitted_at": "2026-11-25T16:02:10Z",
  "determination": "violation"
}
```

This is a response file for a Safety Case in Enterprise Frontier Safeguards (beta), and Anthropic doesn't tell a team when such a file is invalid. The signal is `status.type` in the Safety Case file: if it is still `open` a day after the write, check the response against the validity rules and replace it.

Here the fault is visible. A `violation` determination needs `policy_categories` with one to four confirmed values, such as `["cyber"]`. Other rules worth checking: the file name must match `case_id`, unknown fields aren't allowed, and a byte order mark (Windows PowerShell 5.1 adds one) invalidates the file. Replacement is possible until Anthropic reads a first valid response.